Claude Marketplace purchasing is open to an organization that holds an existing Anthropic spend commitment. Such an organization can apply some of that commitment toward Claude-powered partner solutions, meaning products that Anthropic's customers have built on Claude. Getting started means reaching out to the organization's Anthropic account team.